Ravi, an engineering director at a hotel group, has a pipeline that has Claude draft specifications as soon as a request is approved. He wonders whether the pipeline could also wave finished specs through to development with nobody looking.

Claude Academy's AI-native SDLC playbook draws a line there. Producing spec.md (the requirements and design spec) from intent.md (the approved request) can be automated, but a human teammate always decides whether the two progress to build. The product owner makes that call. For anything the organization classes as higher risk, the product owner consults a technical lead.

The decision also serves as the handoff between stages. Accepting the spec is what starts the plan mode play in Stage 3: Build. Ravi's pipeline can therefore deliver the spec as a pull request, and it then waits for a product owner to accept it.